**One line to bring prompts up to date**

An application's prompts can be updated for Claude Opus 5.6 (`claude-opus-5-6`) by delegating the job to Claude Code. Since prompts should change only where a described behavior really occurs, the request ends by limiting fixes to what the developer confirms. It also supplies the prompting guide's URL as the reference. The whole line is entered through Claude Code's `/claude-api` command:

```text
/claude-api update my prompts for claude-opus-5-6 using https://platform.claude.com/docs/en/build-with-claude/prompt-engineering/prompting-claude-opus-5-6. Only fix behavior that I confirm.
```